The Trussi AI plugin, which brings the Trussi roofing CRM (customer relationship management system) into Claude, has eleven tools beginning with `trussi_list_` on its Claude marketplace listing. A tool here is a named operation that the plugin makes available to Claude. The list tools are:

```
trussi_list_calendar_events
trussi_list_company_documents
trussi_list_customers
trussi_list_dead_lead_reasons
trussi_list_job_catalog
trussi_list_locations
trussi_list_production_orders
trussi_list_project_activity
trussi_list_project_comments
trussi_list_project_files
trussi_list_project_supplements
```